Building an admin screen for her company's enterprise accounts, Noor wants to show whether Anthropic has approved a given customer and which extras come with that approval. She assumes a single yes-or-no value will do.

Enterprise Frontier Safeguards has two levels of approval. It is a program under which Anthropic approves the entity that a user profile represents and may approve any of the program's features. A user profile is the record that a platform registers for an end customer in the beta User Profiles API.

The `BetaUserProfileEfsProgram` object gives a profile's standing in the program through two fields:

```
features: map[BetaUserProfileEfsFeature]
status: BetaUserProfileProgramStatus
```

`status` holds Anthropic's decision on the entity, while each `BetaUserProfileEfsFeature` in `features` describes one feature. Noor gives her screen one line for the entity's decision and a separate row for each feature.